**Q: Everyone on my sales team writes emails and proposals with Claude, and they all come out sounding different. Am I right that the Brand Voice plugin is aimed at this problem?**

Yes, that is one of the use cases in the Brand Voice plugin's listing in the Claude marketplace. The listing describes a marketing or sales team that uses Claude to generate emails, proposals and posts without shared guidelines, so that each person's output sounds different. It says Brand Voice solves this by giving everyone on the team the same guardrails. The claimed result is AI-generated content that stays consistent regardless of who is prompting.